Hana, a consultant on Claude Max, keeps two developer accounts on Claude Platform: an old sandbox and the one where her invoice-reading agent really runs. She planned to attach her plan to the sandbox as a trial and swap afterward.

That plan would backfire with the monthly API credits. A Max, Ultra, or Team plan can link only one Claude Console organization, and Hana can't change the linked organization herself. Changing it later means contacting support. She should link the organization she plans to build in, which is the one running the agent.

The limit also works in the other direction: each Console organization can receive credits from only one plan. If Hana links her Max plan to that organization, her business partner's Ultra plan can't send its credits there as well.